**Comparison: four Anthropic articles on what AI models can do offensively**

During 2026 Anthropic published several articles on the ability of language models to attack systems. They differ in the model examined, the target and the kind of claim.

| Date | Model | Target or task | What Anthropic said |
|---|---|---|---|
| January 16, 2026 | Claude models current at the time | Realistic cyber ranges, with networks of dozens of hosts | The models could succeed at multistage attacks with only standard, open-source tools |
| June 8, 2026 | Large language models | N-day exploit development | Anthropic evaluated how much the models can accelerate and automate this work |
| September 29, 2026 | GLM-5.3 | End-to-end cyber exploits | The model can build them autonomously |
| October 27, 2026 | An unreleased, internal research model | Widely used software such as browsers and operating systems | The model was used over the previous few months to find critical vulnerabilities |

The June evaluation concerns flaws that are already known. An N-day is a vulnerability that has been disclosed but is still unpatched. The October article concerns discovery as well as exploitation, and it gave details of five attack chains that led to remote code execution and other critical impacts with little to no user interaction.

Release status also separates the entries. The model behind the October findings was internal to Anthropic and had not been released. GLM-5.3 had been released, and Anthropic's criticism was that, unlike other frontier models, it came out without meaningful safeguards to limit misuse.